Kwame inherited a half-finished MCP server for a museum's collection catalog. Its web route creates a connection object for every incoming request and then stops. He needs to know which calls come next, in what order, and how each object gets cleaned up.

The project uses v1 of the TypeScript SDK, so the Node/TypeScript guide in the mcp-builder skill of Anthropic's anthropics/skills repository applies; it is meant only for projects already on v1. In its Streamable HTTP handler, three steps follow the creation of the `StreamableHTTPServerTransport`:

```typescript
res.on('close', () => transport.close());

await server.connect(transport);
await transport.handleRequest(req, res, req.body);
```

First, a listener on the response's `close` event closes the transport. Second, the server connects to the transport. Third, the transport handles the request, receiving `req`, `res` and `req.body`. These lines sit inside the `app.post('/mcp', ...)` route of an Express app that uses `express.json()`.